Moving teams to agent-based work takes purpose-built infrastructure, in Anthropic's view. Its list covered tools that speed the path from prototype to production, such as Claude Code, frameworks such as the Agent SDK, and models optimized for coding and enterprise workflows. Anthropic framed strategic scaling, not the decision to adopt, as the question facing leaders in 2026. It made this argument on December 9, 2025, in "How enterprises are building AI agents in 2026."